**Serving a widget's HTML as an MCP App resource for Claude**

A widget's bundled HTML string, called `widgetHtml` below, is exposed as a UI resource at a URI such as `ui://my-app/widget.html`. The content entry carries the URI, a MIME type, the HTML as `text`, and `_meta.ui` settings for the border and the content security policy (CSP). In TypeScript, the MIME type comes from the constant `RESOURCE_MIME_TYPE` and the registration is done by `registerAppResource`, both exported by `@modelcontextprotocol/ext-apps/server`.

```ts
import { registerAppResource, RESOURCE_MIME_TYPE } from "@modelcontextprotocol/ext-apps/server";

registerAppResource(server, "My Widget", "ui://my-app/widget.html", {}, async () => ({
  contents: [{
    uri: "ui://my-app/widget.html",
    mimeType: RESOURCE_MIME_TYPE,
    text: widgetHtml,
    _meta: { ui: { prefersBorder: false, csp: { resourceDomains: ["https://assets.claude.ai"] } } },
  }],
}));
```